A workspace ID is required by every caller of Claude Models on Google Cloud (Anthropic managed), the Anthropic-operated Claude API reached through a Google Cloud project. You find it in the Claude Console. The last setup step, when you first open the console, is the moment to look it up, copy it and send it to the developers who will be making calls.